**What text should a crashed background tool send back to Claude?**

*Building an async tool loop in Python on the Messages API. When the background job raises, is there a recommended shape for the message? Also, why keep the package name around?*

Anthropic's example reads the error from the finished future with `future.exception()` and reports it with `"status": "failed"`. The content joins the package name, the exception class and the message:

```python
error = future.exception()
if error is not None:
    result = {
        "type": "tool_result",
        "tool_use_id": tool_use_id,
        "content": f"{package}: {type(error).__name__}: {error}",
        "status": "failed",
    }
```

For the `api` package, a stopped run would read `api: RuntimeError: The test run was stopped.` The loop stores the package name with each running call so that the name is available for the result when the call fails or you stop it.